Restricting federated Claude API access to one project's nodes is possible for workloads on Google Kubernetes Engine (GKE), provided their identity tokens are requested with `format=full`. The check compares the token's project ID with an expected value, for example `claims.google.compute_engine.project_id == "my-project"`. Under Workload Identity Federation, which trades Google-signed identity tokens for short-lived Claude API access tokens, that expression is added to the Anthropic federation rule as a `condition`.